# What remains after a Claude live translation: questions and answers

Live translation, in beta on Pro, Max, and Ultra plans in Claude for iOS (iPhone only) and Claude for Android, translates an in-person conversation between two people sharing a phone. Here is what becomes of that conversation.

**Is the audio kept?**
No. Anthropic deletes it once both speakers' words have been converted to text. The deletion happens even for a user who has chosen to share voice recordings.

**What is saved, then?**
The conversation itself, as text, in the chat history of the person whose phone was used. It is listed among their chats under a name made from the two languages, such as "English and French."

**Does the other speaker know this?**
They should hear it from you. Before tapping "Start," tell them that AI is translating and that the conversation will be stored as text in your chats.

**Will the chat be used for training?**
Live translation chats aren't used for training.

**What can be done with the saved chat?**
Four things: reading, sharing, renaming, and deleting. Sending a new message in it isn't possible.

**I was the guest on someone else's phone. How do I get the text?**
Ask the person whose phone it was to share the conversation with you. It appears in their chats, and sharing is one of the actions available to them there.

**Where are the wider privacy practices described?**
In Anthropic's Privacy Policy and Privacy Center.